**Attributes of an `allowedEgressHosts` entry**

Each `allowedEgressHosts` entry in Claude Desktop on 3P (third-party deployments) has three attributes. The required `host` is a host, a wildcard such as `*.corp.com` (subdomains only), `$packageManagers`, or `*` for all. A host or wildcard can end in `:port`, which Code ignores. The optional `surfaces` takes `claude`, `code` or both, and applies to both when left out. The optional `tools` takes `WebFetch` to open the host to web fetch alone. Left out, commands can reach the host too.

```json
{"host": "*.corp.com", "surfaces": ["code"]}
```